**Reviewing holdings, balances and past orders**

At the end of each quarter, Priya, a freelance illustrator, sits down to review her investments at Questrade. She wants to know whether Claude can reach her accounts, holdings, balances and earlier orders before she sets anything up.

The Claude marketplace listing for the Questrade plugin answers this with its tool list. Tools are the named operations that the Questrade MCP server offers to Claude. Eight of them concern accounts and the portfolio:

- `list_accounts`
- `get_portfolio`
- `get_positions`
- `get_balances`
- `get_balance_sheet`
- `get_balance_sheet_account`
- `get_account_activities`
- `get_order_history`

The names line up with her review: accounts, portfolio, positions, balances, activity and order history. Priya doesn't need to memorize them, because the listing describes the server as a natural-language interface to the brokerage account, where she reads her portfolio through conversation.